The same pump has failed again, and a maintenance planner at a chemical plant wants a suggestion on servicing it more often. Her plant gives Claude exported files only, with no live link to the maintenance system.

She still gets a suggestion, after one question. The `breakdown-diagnosis` skill of Claude for Manufacturing includes a PM adjustment step, which drafts the change in preventive maintenance interval that would stop a failure recurring. Without a live connector to a CMMS, the maintenance management system, the skill does not have the current PM plan. The step then degrades to a recommendation that first asks what the current interval is.

The step stays in the skill with or without a connector. The planner states how often the pump is serviced now, and the resulting proposal is a draft for her, since the planner owns that schedule.